Halfway through adding a clinic manager's Slack login to a veterinary appointment bot, the developer stops: should the server address be written `mcpServerUrl` or `mcp_server_url`? For a Claude Managed Agents (beta) vault, the store of credentials for MCP tool servers, the Anthropic PHP SDK mixes two styles in one call. The arguments of `$client->beta->vaults->credentials->create` are camelCase named arguments (`vaultID`, `displayName`), while the keys inside the `auth` array are snake_case (`mcp_server_url`, `access_token`, `expires_at`).

```php
$credential = $client->beta->vaults->credentials->create(
    vaultID: $vault->id,
    displayName: "Alice's Slack",
    auth: [
        'type' => 'mcp_oauth',
        'mcp_server_url' => 'https://mcp.slack.com/mcp',
        'access_token' => 'xoxp-...',
        'expires_at' => '2026-04-15T00:00:00Z',
        'refresh' => $refresh, // token_endpoint, client_id, scope, refresh_token, token_endpoint_auth
    ],
);
```

So the answer is `mcp_server_url`, because the address is an array key. Note also the capital `ID` in `vaultID`.